Cybersecurity defenses built around a perimeter are falling behind modern threats, and those threats are also getting faster. Anthropic makes both claims at the start of a guide on securing AI agent deployments, before it goes on to show how Zero Trust can be applied to them. In its words, perimeter-based defenses "can't keep up with modern threats." The argument appears in the guide "Zero Trust for AI agents."